Claude Opus, the most intelligent of Claude's three model families, supports reasoning. In this context, reasoning means that the model can give a quick response to a simple task or spend time thinking through a more complex problem. Opus decides on its own how much reasoning a request needs, which Claude Haiku 4.5 does not do.